One hour is a time to live that a PHP developer can request for Claude's prompt cache. The request is made inside the cache marker itself, on the block being marked. With the Anthropic PHP SDK, the marker is normally `['type' => 'ephemeral']`, and the one-hour version extends it with a `ttl` entry set to `'1h'`.

```php
system: [
    [
        'type' => 'text',
        'text' => $handbook,
        'cacheControl' => ['type' => 'ephemeral', 'ttl' => '1h'],
    ],
],
```